Whether a person is filing an issue, working on a pull request, joining a discussion or using any other communication channel associated with the anthropics/anthropic-sdk-rust project, the same conduct rules are in force, because they cover all project spaces. Someone who represents the project in public spaces is bound by them there as well. Both conditions are stated under the "Scope" heading of the Code of Conduct for the Anthropic SDK for Rust.